**Q: Staring at a blank file. My Claude customer support prompt has to cover greetings, product questions, staying on topic and quotes. How do I approach writing it?**

Write it one part at a time. Break the complex prompt into subsections and go task by task, defining what Claude needs to do each task well. For a car insurance chatbot, you would begin with the "Greeting and general guidance" task and then add the car insurance and electric car insurance information. This piecemeal structure also makes debugging easier, since you can adjust an individual part of the overall prompt more quickly.

While writing, balance two needs. Claude must have enough direction and context to respond appropriately, and enough flexibility to handle a wide range of customer inquiries.